A user taps a "short answers" toggle, and the app wants the change applied without discarding what the Claude API has already cached. The request keeps three things as they were or in order: an unchanged cached system block, the history, and the newest user turn. The length limit follows them as the final entry.

```json
"system": [{"type": "text", "text": "<stable core>", "cache_control": {"type": "ephemeral"}}],
"messages": [
  ...history,
  {"role": "user", "content": "..."},
  {"role": "system", "content": "Terse mode enabled - keep responses under 40 words."}
]
```

That last line is a mid-conversation system message. It can carry only text, and the model (Claude Mythos 5.2, for instance) and platform must both support it.